Claude for Word runs on three kinds of Microsoft Word builds:

- Word on the web
- Word on Windows with a Microsoft 365 subscription, Version 2205, build 15202.10000 or later
- Word on Mac, version 16.61, build 22040100 or later

The Mac option carries an operating system requirement as well: macOS 13.3 or later. Anyone running an earlier version of macOS should use Word on the web in a current browser.